Peaks per cell and fragments per cell are the key quality-control metrics for single-cell ATAC-seq data in the PeakVI workflow of the scvi-tools skill, from Anthropic's Bio-Research plugin. The workflow keeps them in `adata.obs` as `n_peaks` and `total_fragments`. Neither column is calculated from scratch; each is a copy of a scanpy column whose default name suits other data:

```python
adata.obs['n_peaks'] = adata.obs['n_genes_by_counts']
adata.obs['total_fragments'] = adata.obs['total_counts']
```

The originals, `n_genes_by_counts` (peaks) and `total_counts` (fragments), are written by running `sc.pp.calculate_qc_metrics(adata, inplace=True)` beforehand.